`inferenceGatewayAutoModeServerChecks` did not belong in `gateway.yaml`: adding it there stopped a Claude apps gateway from starting. Claude Desktop v6.28899.2 (2026-11-19) changed Auto mode for third-party (3P) deployments in which a Claude apps gateway serves the settings, so that sessions used the provider's safety check. Avoiding that check meant setting `autoModeEnabled` to `false` in each policy, and that setting turns Auto mode off entirely.